Anthropic's clinical-trial-protocol skill includes electrocardiogram (ECG) and cardiac assessments in Section 8.2 only if they are required. When an ECG is needed, it calls for a 12-lead ECG, a specified QTc formula (Fridericia or Bazett) and a defined QTc prolongation threshold, giving QTc >480 ms or an increase >60 ms from baseline as an example. When cardiac assessments are needed, it calls for an echocardiogram or MUGA scan measuring left ventricular ejection fraction (LVEF), with an LVEF decline threshold for dose modification or discontinuation.